**Q: I'd like to see repo skills working in Claude Managed Agents before writing any of my own. Is there a public repo with a ready-made one?**

Yes, the public `anthropics/claude-cookbooks` repository on GitHub ships a skill called `cookbook-audit`, which audits an Anthropic Cookbook notebook against a rubric. Its directory holds the instructions in `SKILL.md`, the scoring rubric in `style_guide.md`, and a script named `validate_notebook.py`.

Mount `https://github.com/anthropics/claude-cookbooks` as a `github_repository` resource in a Claude Managed Agents session (beta `managed-agents-2026-04-01`), and you get instructions, a reference file and a runnable script together. A fine-grained personal access token with public-repo read access is enough for this repository. Run the session on an Anthropic-hosted `anthropic_cloud` environment, because self-hosted sandboxes don't clone GitHub repositories.